**Q: My understanding is that Claude Code puts the telemetry mod in place on its own, and that a plugin I install from some unofficial source can't record rows through it. Have I got that right?**

Yes, on both points. The CLI itself seats the `telemetry` mod, meaning it puts the plugin in place, on every build whose own analytics are on, and nowhere else. Once seated, the mod serves two groups: the plugins bundled with the CLI and the official ones, such as those from an official marketplace. Every other caller's rows (from `$.telemetry.log`) and marks (from `$.telemetry.mark`) are refused. One kind of call is exempt: a `telemetry.log` entry addressed to `collector`, the operator's configured collector, is passed on whoever sends it.